Which scan results should let a build through? The author of a newsroom's fact-sheet plugin pipeline currently promotes only on `pass`, so unscanned builds and builds with warnings get stuck.

For a pinned plugin (one whose uploads are stored but not served), the Claude Enterprise Plugins API flow for each build begins by recording the plugin's `latest_version_id`. The pipeline next uploads with `POST /v1/organizations/plugins/{plugin_id}/versions` and reads the new version's `content_scan`.

| Result | Action |
| --- | --- |
| `null` | No scan exists; promotion is allowed. |
| `completed` with `pass` or `warn` | Promotion is allowed. |
| Anything else | Keep the version's ID and skip promotion in this run. |

Either way, the run continues by sending `served_version_id` to `POST /v1/organizations/plugins/{plugin_id}`: the new build's ID if promoting, otherwise the ID of the version that should stay served.